**Drafting a runbook for upgrading our Claude Enterprise MCP tunnel. What are the stages, and does one pass cover all our installs?**

An upgrade to a new release has five stages, in this order:

1. Verify the release's signatures and provenance with cosign.
2. Rebuild any images that you built yourself, such as ones with a forward proxy's CA added, and pin the new digests.
3. Prepare the release with Helm or Docker Compose.
4. Apply the change.
5. Test the tunnel with a tool call.

One pass covers one install, so repeat the sequence for each install of the tunnel stack. Put one rule at the top of the runbook: no file changes until the release passes verification. A research preview tunnel needs its own checks before these stages.